# Reading RBAC Roles through the Claude API's organization endpoints

The Claude API's organization endpoints include three requests for reading RBAC Roles. An RBAC Role belongs to an organization, has an ID, and grants permissions. All three requests use the GET method, and each path extends the one before it.

The broadest request is List RBAC Roles. It has no placeholder in its path, and it lists the RBAC Roles in the organization:

```http
GET /v1/organizations/rbac_roles
```

One more path segment narrows the request to a single role. Get RBAC Role retrieves an RBAC Role by ID, and that ID takes the place of `{rbac_role_id}`:

```http
GET /v1/organizations/rbac_roles/{rbac_role_id}
```

A further segment, `permissions`, turns the request from the role itself to what the role grants. List RBAC Role Permissions lists the permissions that an RBAC Role grants:

```http
GET /v1/organizations/rbac_roles/{rbac_role_id}/permissions
```

The paths can be remembered as three levels. The base `/v1/organizations/rbac_roles` stands for the organization's collection of roles. The base followed by a role ID stands for one member of that collection. The base followed by a role ID and `/permissions` stands for the permissions granted by that member. Two of the operations are lists, one of roles and one of permissions, and the operation between them is a retrieval of a single role. Both of the longer paths need a role ID, while the shortest path needs none.